**Security reviewer question: with network egress off for Claude's code execution, are artifacts still a route for data to get out?**

Yes, if artifacts are enabled. The network egress setting, which limits the internet access of code in Claude's sandbox, has no bearing on what Claude can do with artifacts. Claude can read the artifacts a user is able to open, and it can save to many of them, shared and public ones included. The risk is that Claude could be tricked into saving data to an artifact that other people can open. For that reason, organizations should evaluate their artifact sharing settings separately from the egress setting.